Agenda ordering for Core Maintainer review meetings in the Model Context Protocol (MCP) project follows SEP-3398, accepted 2026-10-14. Release managers put ready formal reviews ahead of pre-reviews. Inside each of those two categories, proposals aligned with the roadmap lead, and the rest of the ordering goes by readiness date, oldest first. Any scheduling exception has its reason recorded in the SEP review queue. A spot in the queue guarantees neither review time nor inclusion in a release.